**Why a C# MCP server may accept a recently expired token**

An access token that expired a few minutes ago can still pass validation in a C# Model Context Protocol (MCP) server, because ASP.NET Core's JWT (JSON Web Token) bearer authentication allows five minutes past expiry by default. That authentication is registered with `AddJwtBearer`, which also fetches the signing keys from the authorization server and verifies signature, issuer, and audience. To cut the allowance to 30 seconds, set the `ClockSkew` property among the other validation settings:

```csharp
options.TokenValidationParameters = new TokenValidationParameters
{
    // other validation settings omitted
    ClockSkew = TimeSpan.FromSeconds(30),
};
```